A research software engineer typed his secret into a hidden prompt, could not see what he entered, and now Asana answers with `invalid_client` when Claude Code tries to connect.

For the Asana plugin for Claude Code, the fix is to double-check the Client ID and re-enter the Client Secret, both of which come from his Asana OAuth app. Re-entering the secret means removing the server and adding it again. In the terminal he first runs:

```bash
claude mcp remove asana
```

Then he re-runs the add command, with `YOUR_CLIENT_ID` replaced by the Client ID he has checked:

```bash
claude mcp add --transport http \
  --client-id YOUR_CLIENT_ID --client-secret \
  --callback-port 8080 \
  asana https://mcp.asana.com/v2/mcp
```

Because `--client-secret` has no value, Claude Code prompts for the secret again, and he enters it afresh.